The `ant` CLI's error output, shown whenever the Claude API returns an error, has two parts. First come the method, the URL, and the response status, as in this line for a missing agent:

```text
GET "https://api.anthropic.com/v1/agents/agent_011CZZVDfwpymJkThABEftc3": 404 Not Found
```

The response body follows. Both parts are written to stderr, and the command's exit code is 1.